**Steps three and four of a Claude Fable 5.2 migration**

Steps three and four of migrating to Claude Fable 5.2 are observation and targeted fixes. In step three, run your longest agentic tasks and note where the model:

* stops early
* asks for approvals it doesn't need
* goes quiet
* delegates more than the task needs
* adds to existing code where you wanted it restructured

In step four, add Anthropic's suggested prompt text or follow its advice for each behavior you saw. Make one change at a time, and measure its effect and token cost on your own tasks.